A webhook endpoint for Claude Managed Agents may be notified of a new memory store that your code never created. That can happen when an Anthropic-operated process clones one of your stores: the clone is announced with `memory_store.created`, the same `data.type` that your own creations trigger. Archival is reported by `memory_store.archived`, which stays quiet if the store was in the archived state already.